Amara leads the backend team for an appliance repair company. Technicians want to photograph a broken dishwasher panel and ask the company's Claude-powered assistant about it. She has blocked out two weeks, expecting to design a separate exchange for pictures and new handling for whatever comes back.

That redesign is unnecessary, because a Claude API conversation with images works just like a text-only one. Her server sends Claude a user message, and the difference is in what that message contains: an image block holding the photo as well as a text block holding the technician's question. Claude responds with a text block containing its analysis. The team's work lies in building the image block, using either base64-encoded data or a URL to the image, and in respecting the image limits, such as 10MB per image after base64 encoding. The reply is text, as in the chats they already run.